**Q: I figured `GetWorkspace` and `UpdateWorkspace` would let me read and edit our organization's policy for new workspaces. Are those the right actions?**

They aren't. On Claude Platform on AWS, the organization's policy for new workspaces has its own pair of `aws-external-anthropic` IAM actions. `GetAccountWorkspacePolicy` lets you see that policy, and `UpdateAccountWorkspacePolicy` lets you change it.

When you write a custom IAM policy for setting up Enterprise Frontier Safeguards (EFS), which is in beta, include both and allow them on `Resource: "*"`. Add them even if the "IAM actions for Claude Platform on AWS" page doesn't list them. You still need `GetWorkspace` and `UpdateWorkspace`, since they are among the other actions required to add cloud resources and turn on EFS for a workspace.